The Workable MCP server, in the words of Workable's listing on the Claude marketplace, "turns natural language into real actions across your recruiting and HR operations." The server is what connects an AI assistant directly to Workable, so a request phrased in ordinary language becomes an action there. Three example uses appear in the listing: sourcing talent, tracking approvals and pulling workforce insights.